**Is there a numeric threshold parameter where Claude Managed Agents flips from spawning subagents to a workflow run?**

Express that switch as a sentence in the lead agent's `system` prompt. In a Managed Agents multiagent session (beta), the lead can spawn a subagent thread per task or start a workflow run, which handles work with many pieces, such as hundreds of documents, better than a roster of subagents does. A research lead with a cheap worker named "Web researcher" can use this line:

> When there are more questions than a few spawns can cover, start a workflow run that gives each to Web researcher.

Pair the sentence with configuration: in the lead's `multiagent_20261001` block, `workflows` is `"type": "enabled"` and the worker's ID appears in that block's `predefined_agents` list.